**Decision guide: sizing an agent and its model to the task**

These questions follow the advice in Anthropic's guide "Building effective AI agents."

**What kind of work will the agent do?** The guide holds that success rests on picking suitable models, technologies and architecture. Answering routine support queries and analyzing complex datasets across several research domains call for fundamentally different designs, and complexity beyond what the business requires adds cost without proportional value.

**Can one single-purpose agent cover it?** If so, begin there. Under the heading "start simple, scale intelligently," Anthropic suggests starting with agents that do one thing well and making them more sophisticated gradually as requirements evolve. A simple system uses fewer tokens and less compute, is easier to debug, and yields clear metrics tied to business outcomes.

**How capable must the model be?** Three factors have to be balanced: capabilities, speed and cost.

| Workload | Model the guide recommends |
|---|---|
| Multi-agent coding frameworks | The most capable model available |
| Complex financial analysis | The most capable model available |
| Thousands of straightforward customer support tickets | A lighter, faster model |
| Extracting data from forms | A lighter, faster model |

For the last two rows, the guide says the lighter model does the job just as well at a fraction of the cost. Its analogy is a toolbox: nobody hangs a picture frame with a sledgehammer or demolishes a wall with a tack hammer.

**How many requests are expected?** Volume raises the stakes. Sending a simple task to a premium model is wasteful, and at scale it is also slower and more expensive. The guide warns that across hundreds or thousands of requests these differences compound quickly.